A solo developer prototyping a price-comparison agent is about to let Claude drive the mouse on her own laptop. She hesitates, because a stray click could land in her real files, yet she still wants to watch the agent work.

Anthropic's computer use reference implementation, a working example for the computer use tool, shows the arrangement she needs. For security and isolation, it runs the whole computing environment inside a Docker container. That environment consists of the virtual display, the Linux desktop, the applications, the tool implementations that carry out Claude's requests, and the agent loop that passes actions and results back and forth.

The container has port mappings for viewing and interacting with the environment, so she can watch and use the sandboxed desktop. The implementation, including its Dockerfile, is in the `computer-use-demo` directory of the `anthropics/claude-quickstarts` GitHub repository.